Once an evaluation has been run in lesson 5 of Anthropic's prompt evaluations course, a separate command displays how it turned out. The lesson, "Promptfoo for evals: an introduction", has learners launch the evaluation with `promptfoo eval`. To see the results afterwards, its README in the anthropics/courses repository on GitHub says they can run:

```
promptfoo view
```